Before a quarterly committee meeting, the investment director of a university endowment has a mixed list of chores. He needs to look up holdings, study a few investments, find a particular entity, pull performance numbers, and check how a feature of his portfolio software works. His team keeps its data in Chronograph, and he wonders whether all of this can be done from Claude.

The Chronograph MCP server, the connector listed for Chronograph in the Claude marketplace, covers each kind of task on his list. According to the listing, it allows users to do five things: query portfolio data, analyze investments, search for entities, retrieve performance metrics, and access Chronograph's help documentation. The last capability means that his how-to question can go through the same connector as his data questions. He adds it with the "Add to Claude" link on the marketplace listing.